# Worked example: waiting for a PHP Message Batch and tallying outcomes

Suppose a PHP script has already submitted a Message Batch (a set of Claude API message requests sent together) and holds the returned object in `$batch`. The goal is a count of how the requests turned out, plus the stop reason of each successful message.

The first job is to wait. In the Claude API PHP SDK, you fetch the batch again with `retrieve()` until its `processingStatus` reads `'ended'`. The 30-second pause here is an arbitrary choice for the example.

```php
while ($client->messages->batches->retrieve($batch->id)->processingStatus !== 'ended') {
    sleep(30);
}
```

Next comes the tally. Four values are possible for `$entry->result->type`, so the script prepares a counter for each and walks the entries that `resultsStream()` supplies:

```php
$counts = ['succeeded' => 0, 'errored' => 0, 'canceled' => 0, 'expired' => 0];

foreach ($client->messages->batches->resultsStream($batch->id) as $entry) {
    $counts[$entry->result->type]++;

    if ($entry->result->type === 'succeeded') {
        echo $entry->customID, ': ', $entry->result->message->stopReason, "\n";
    }
}

print_r($counts);
```

Two different fields are at work. `processingStatus` belongs to the batch as a whole and tells the script when to stop polling. `result->type` belongs to one entry and reports that request's outcome, which is why the loop confirms `'succeeded'` before it touches `$entry->result->message`. Each printed line starts with `customID`, the identifier given to the request at creation.